**RAG context segment: what replacing it invalidates in Claude prompt caching**

The RAG context segment is the third of four cached segments in a Claude Messages API prompt whose `cache_control` breakpoints follow the order tools, instructions, RAG documents, conversation. Replacing the documents in it leaves two segments reusable: tools and instructions. The RAG segment itself is invalidated, and so is the conversation history segment, because the history comes after the documents. During a conversation on Claude models with preserved thinking, such an edit can return a 400 error when thinking blocks are sent back, so the change belongs in a new message.